**Q: My Go CLI should print Claude's words as they arrive, show tool arguments too, and add a newline when a message ends. Which event types do I handle from the streaming tool runner?**

Use two type switches inside the event loop of the Go SDK's beta tool runner, where each `event` comes from a stream yielded by `runner.AllStreaming(ctx)`. The outer switch on `event.AsAny().(type)` separates content deltas from the end of a message. The inner switch on the delta separates text from partial input JSON.

```go
switch eventVariant := event.AsAny().(type) {
case anthropic.BetaRawContentBlockDeltaEvent:
	switch deltaVariant := eventVariant.Delta.AsAny().(type) {
	case anthropic.BetaTextDelta:
		fmt.Print(deltaVariant.Text)
	case anthropic.BetaInputJSONDelta:
		fmt.Print(deltaVariant.PartialJSON)
	}
case anthropic.BetaRawMessageStopEvent:
	fmt.Println()
}
```

`anthropic.BetaTextDelta` carries text in `.Text`, `anthropic.BetaInputJSONDelta` carries its fragment in `.PartialJSON`, and `anthropic.BetaRawMessageStopEvent` marks the end of a message.